Auditors at a trivia league review how Claude Sonnet 5.6 judged disputed answers. The app requests summaries of the reasoning, yet a few rulings have a blank explanation. The developer has been labeling them all "unknown error" and wants something more exact.

The place to look is the stop reason on the Claude API response. With `display` set to `"summarized"` in `thinking`, Claude Opus 5.6 and Claude Sonnet 5.6 can return a thinking block with no text, and the stop reason shows whether a refusal or the output limit cut the reasoning off. A `stop_reason` of `max_tokens` marks the output limit, which thinking and answer text share.

A third outcome is possible: on these two models, an empty block can also appear in a response that ends normally. If the block has a signature, it is valid and gets sent back unchanged.